The unified HIPAA configuration, or the earlier (local mode) one, lets a Claude for Enterprise organization that has enabled HIPAA bring certain Claude Code use under its Business Associate Agreement (BAA) without Zero Data Retention (ZDR). Once either configuration is applied, the coverage extends to local sessions in the Claude Code CLI and in the Code tab in Claude Desktop. An organization that lacks the HIPAA configuration still needs ZDR for its BAA to cover Claude Code.